`BetaManagedAgentsStaticBearerUpdateParams` is the `auth` shape that the Claude API's beta Update a Credential endpoint uses for a static bearer token credential in a vault. Its `type` is `"static_bearer"`. The optional `token` field holds the new static bearer token that replaces the stored one, and it must be 1 to 8192 characters with no control characters. The credential's `mcp_server_url`, the address of its MCP (Model Context Protocol) server, is immutable.

```json
{
  "auth": {
    "type": "static_bearer",
    "token": "NEW_BEARER_TOKEN"
  }
}
```